**Which ID to pass when working with Bedrock session threads in Go**

The positional ID for a thread call in the beta Bedrock namespace of anthropic-sdk-go depends on the task. Listing (GET /v1/sessions/{session_id}/threads) needs the session ID and gives a `*pagination.PageCursor[anthropic.BetaManagedAgentsBedrockSessionThread]`. Fetching (GET /v1/sessions/{session_id}/threads/{thread_id}) and archiving (POST /v1/sessions/{session_id}/threads/{thread_id}/archive) accept just the thread ID positionally, even though their paths contain two IDs, and each gives one `*anthropic.BetaManagedAgentsBedrockSessionThread`. Creating, updating and deleting threads have no methods on `client.Beta.Bedrock.Sessions.Threads`, which offers only `List`, `Get` and `Archive`.

```go
var listParams anthropic.BetaBedrockSessionThreadListParams
threads, err := client.Beta.Bedrock.Sessions.Threads.List(ctx, sessionID, listParams)

var getParams anthropic.BetaBedrockSessionThreadGetParams
thread, err := client.Beta.Bedrock.Sessions.Threads.Get(ctx, threadID, getParams)

var archiveParams anthropic.BetaBedrockSessionThreadArchiveParams
thread, err = client.Beta.Bedrock.Sessions.Threads.Archive(ctx, threadID, archiveParams)
```